A hand-written loop sits at the heart of a fan-fiction beta-reading tool: if Claude declines a chapter, the code swaps the model name and sends the chapter again. The author would like to delete that loop, provided the tool's models are covered by something built in.

Client-side fallback replaces it. With this beta feature of Claude Platform, the SDK retries a refused request on the models that the developer lists. The supported models are:

- claude-fable-5, claude-fable-5-1 and claude-fable-5-2
- claude-mythos-5, claude-mythos-5-1 and claude-mythos-5-2
- claude-opus-5, claude-opus-5-5 and claude-opus-5-6
- claude-sonnet-5-5 and claude-sonnet-5-6
- claude-haiku-5-5

The tool runs claude-fable-5-1 with claude-sonnet-5-6 as its backup, and both are on the list. The retries come from SDK middleware, which needs a non-empty fallback list and calls made through the beta Messages method, such as `client.beta.messages.create`.